While writing an adapter for a Claude furniture-assembly helper, an engineer starts on a lookup table that maps file extensions to display types. The test inputs are a mix of local diagrams, tiny embedded icons and product web pages.

That table is unnecessary for a hillclimb eval report. In the hillclimb state schema (v2) for `state.json`, an `Attachment` needs only `ref`, a string that can be a path relative to the flow root, a `data:` URI or a URL. The `kind` field is optional because it is inferred from `ref` when omitted, and `alt` is optional too.

```json
"attachments": [
  { "ref": "inputs/bookshelf-step4.png", "alt": "Step 4 diagram" },
  { "ref": "https://example.com/bookshelf" },
  { "kind": "text", "ref": "inputs/parts-list.txt" }
]
```

The engineer can still set `kind` explicitly, as the third entry does.